**Q: I care about overhead as much as pass rates. Which resource numbers does the skill-creator analyzer look at in a benchmark, and what is it looking for?**

In the metrics step of a benchmark analysis, the skill-creator analyzer agent examines three fields: `time_seconds`, `tokens` and `tool_calls`. It uses them to see whether the skill significantly increases execution time, whether resource usage has high variance, and whether outlier runs skew the aggregates. Findings are reported as plain notes. An illustrative one from the agent's instructions is "Token usage is 80% higher with skill, primarily due to script output parsing", which is an example of the format and not a measured figure.